**Q: PKCE only matters for the browser redirect, right? I figured the popup inside Zoom could skip it.**

No. The Zoom Apps SDK OAuth reference in the partner-built Zoom plugin (in Anthropic's knowledge-work-plugins repository) says that all Zoom Apps OAuth must use PKCE, short for Proof Key for Code Exchange, and that covers the In-Client flow along with the web-based and third-party flows. PKCE involves two values. The verifier is stored on your server and is never exposed to the client. The challenge, which is derived from the verifier, is the value sent with the authorization request.